Not every hospital stay makes an event serious: social admissions, elective procedures and hospitalizations planned in the protocol are excluded. A new or prolonged hospitalization otherwise qualifies, as do death, a life-threatening event, persistent or significant disability, a congenital anomaly or birth defect, and an important medical event requiring intervention. Meeting just one of these six criteria makes it a serious adverse event (SAE) under the clinical-trial-protocol skill in Anthropic's life-sciences repository, which cites 21 CFR 812.3(s) for devices and 21 CFR 312.32 for drugs.